A fail at (tier k, effort e) in the model × effort cost walk means that Claude model tier k missed the eval's quality floor at effort level e. By tier monotonicity, the walk presumes that every lower tier fails at effort e too, and it raises effort on tier k. Once an incumbent (a promoted passing cell with cost c*) exists, the walk steps only into cells projected under c*, for one or two notches at most, because quality is too weakly monotone in effort to chase further.